Eager to show a demo by Friday, a developer at a small energy company plans to give the Slack data bot broad access now, tighten it later, and add logging after launch.

Anthropic's data team advises against both shortcuts in its August 13, 2026 article on Claude Tag. Decide what the service account, the identity Claude Tag uses to query the warehouse, can read before writing any agent code, because widening access later is much easier than clawing it back. Log the structured event on the very first question, since month-old conversations will not be instrumented retroactively.

Between those steps comes distribution of skill files, the markdown instructions Claude reads. Pick mounted-repo or skills-over-MCP, then verify freshness end-to-end: change a skill file and confirm that Claude Tag picks it up within your SLA.